A `404` for a Bundle from the Claude Tag API (beta, Claude Enterprise organizations only) doesn't always mean that the Bundle doesn't exist. Consider the Bundle that Claude Tag creates for a channel and that people edit in claude.ai, known as the channel's own Bundle. It never shows up when the API lists Bundles, and a request for it gets `404`, because it is one of the Bundles that Claude Tag manages for itself.